The value `managed-agents-2026-04-01` names a beta header, and dynamic workflows in Claude Managed Agents require it. With dynamic workflows, an agent writes a program that runs other agents, collects what each returns, and combines the results. No second beta header is listed as required for this feature, which is in beta on every model.

```
managed-agents-2026-04-01
```